Imagine a report with ten headings, where the prompt showed how to style the first heading and the other nine came back untouched. Nothing in the prompt said that the rule covered all ten. Claude Opus 4.8 interprets prompts literally and does not silently carry an instruction over from one item to the next, a trait that is strongest at lower effort levels. Fix it by stating the scope outright: write that the rule applies to every heading in the report.